**Q: We've got piles of survey responses and business emails. Am I right that Anthropic lists this sort of office text work as a use for Claude in Microsoft Foundry?**

You are right. It falls under the use case that Anthropic's Claude in Microsoft Foundry page calls productivity. Anthropic says there that Claude can extract relevant information from business emails and documents, and that it can categorize and summarize survey responses. The page adds that Claude can "wrangle reams of text with high speed and accuracy," meaning that it handles large amounts of text. Both kinds of material you have, the surveys and the emails, are named in that description.